**New to self-hosted Claude Managed Agents. When my agent authenticates to an MCP server with an agent identity token, is that token handed to the model or the shell?**

No. The agent identity token is a short-lived JWT that your Managed Agents server signs and attaches to the agent's MCP requests. The server gives it neither to the model nor to the worker, the component that runs the agent's shell and file tools. This holds whichever field you use in the MCP server entry, `auth` or `agent_token_header`.

Should the MCP server repeat the token in an answer, your Managed Agents server substitutes the text `[agent token removed]`. That substitution handles only a simple echo, so it doesn't stop an MCP server that splits or re-encodes the token in a tool result.